Subtitle files for a feature film were coming back cut short in a localization studio's agent. The developer had run them through a token counter, got about 30,000 tokens, and believed the cutoff was 100,000 tokens and concerned only third-party tool servers. The file had been printed with plain `bash`.

Both assumptions were wrong. In Claude Managed Agents, the threshold for offloading a large tool output is 100,000 characters, which is roughly 25,000 tokens, so the number to compare against is the character count. The rule also covers the built-in agent tools, such as `bash`, `grep` and `web_fetch`, as well as tools from MCP (Model Context Protocol) servers. Nothing was lost: an output over the threshold is saved to a sandbox file, and the agent gets a truncated preview plus a path that it can `read`.